Computer use is a feature of the Claude Desktop Code tab that lets Claude open your apps, control your screen, and work directly on your machine the way you would. It suits a desktop tool with no CLI or a task that only works through a GUI. Unlike the sandboxed Bash tool, computer use runs on your actual desktop with access to whatever you approve. Claude checks each action and flags potential prompt injection from on-screen content, but the trust boundary is different.